Catching type errors is the purpose of two Claude Code hooks suggested by the claude-automation-recommender skill in the claude-code-setup plugin. Both use the PostToolUse event. In a Python codebase, the signals are `pyrightconfig.json`, `mypy.ini` or mypy in `pyproject.toml`, and the suggested checker is mypy/pyright. In a TypeScript codebase, the signal is `tsconfig.json`, and the hook runs this command:

```
tsc --noEmit
```